**Q: I make short videos and I'd love captions where the words light up. Does the QuickDesign CLI do that, what will they look like, and what does it cost?**

`quickdesign video subtitle <video>` in `@quickdesign/cli` burns karaoke-style auto-subtitles into a video. It uses ElevenLabs ASR (automatic speech recognition) together with libass, and the CLI's README puts the cost at about $0.03 per minute. Local files are auto-uploaded to R2.

The default preset is Montserrat 65px bold, 5 words per line, bottom-positioned, with a yellow highlight. The `--style` flag offers five choices: `default`, `tiktok`, `minimal`, `karaoke` and `reels-pop`.

```text
quickdesign video subtitle <video> [--style default|tiktok|minimal|karaoke|reels-pop] [--language] [--font-name] [--font-size] [--position] [--wait] [-o path]
```